**Postmortem (training exercise): a test cleanup that stopped production billing**

*Setting.* A company runs two apps on Claude Platform OAuth (beta), one for testing and one for production. Both use Linked billing, in which a connection ties a customer's Claude organization to a user profile so that requests can bill the customer. One pilot customer's profile was connected to both apps.

*What happened.* An admin meant to end only the test connection. She opened the profile from the User profiles page in the Claude Console and clicked **Unlink** at the top right. That control, like the one in the profile's row menu, ends the profile's connections to every app the organization has, test apps included.

*Impact.* Roughly 10 seconds later, which is the typical delay no matter who unlinks, new production requests billing the customer were refused with `403 user_profile_billing_not_authorized`. A job that used the customer's access token logged `401 authentication_error`, which such requests can get instead. Requests already in flight completed and were charged to the customer. Billing stayed off until the team exchanged the code from a new approval, and the old OAuth tokens, now useless, were deleted from the secret store.

*Why the customer was surprised.* Anthropic sends no email for a Console unlink. It emails the customer's Admin and Billing members only for back-end unlinks, through `auth.claude.com` or the Claude API, and doesn't guarantee that those messages are sent or delivered.

*Actions.*

1. To end one app's connection, open that app's **Overview** tab, find the customer under **Linked customers**, and choose **Unlink** in the row menu.
2. Notify the customer directly after every unlink, whichever route was used.